**Workflow stages that each need their own instructions**

*My Claude API onboarding bot goes intake, then setup, then wrap-up. At each stage I replace the `system` text. That's standard practice, surely?*

It has a price in a cached conversation. The `system` field has already been sent, and rewriting it partway through can restart the prompt cache, which means losing the faster time to first token that a cache read would have given. Leave `system` as it was when the conversation began. When a new stage starts, deliver its instructions as a mid-conversation system message. That form is append-only: it adds to the history and edits nothing earlier. Save real edits to `system` for between conversations.